The comps-analysis skill, part of the market-researcher plugin in Anthropic's anthropics/financial-services GitHub repository, teaches Claude to build comparable company analyses as spreadsheets. It sets an order of work. All raw data goes in first, typed as blue text, and only once those inputs are complete does formula writing begin. Formulas are then built row by row, and each calculation is tested before the next one is started. The skill's color convention marks input cells in blue and formula cells in black.